The cost tracker in a vintage synthesizer marketplace multiplies a fee by every link that Claude's online lookups return, and it also charges for lookups that broke. Its totals never match the bill.

Claude's web search tool is metered per search. A search counts as one use whether it brings back two results or twelve, at $10 USD per 1,000 searches on the Claude API, plus standard token costs for search-generated content. A search that fails with an error is not billed.

Failures arrive inside a 200 response, so the tracker has to inspect the block, where `content` is a single error object:

```json
{
  "type": "web_search_tool_result",
  "tool_use_id": "srvtoolu_a93jad",
  "content": {
    "type": "web_search_tool_result_error",
    "error_code": "max_uses_exceeded"
  }
}
```

An empty `content` list is different: that search succeeded and matched nothing, and it is not an error.